# How to get an invoice for a Claude Pro, Max, or Ultra plan

These steps apply to Claude Pro, Max, and Ultra subscriptions purchased on the web.

## Open an invoice in Claude

1. Click your initials or name in the lower left corner.
2. Select "Settings" from the menu.
3. Go to Settings > Billing.
4. Locate the Invoices section.
5. Click "View" beside the invoice you want to open.

## Find the emailed copy

Every invoice is also sent automatically to your billing email address, so there is nothing to request. Search that inbox for the subject line "Your receipt from Anthropic" to bring up the ones sent earlier.

## Choose the name that appears on invoices

You may want invoices to carry a name other than the one tied to your payment method, such as a business name. The control for this is a checkbox labeled "Use a different name on invoices". It appears when you add or update a payment method in Settings > Billing, and checking it lets you use the other name.

Set this up before the payment that you want invoiced under that name, because a paid invoice is final. Once an invoice has been paid, there is no way to edit the information on it. Asking Anthropic does not change the outcome: its internal teams cannot reissue paid invoices or modify information on previous ones. If an invoice you open in the Invoices section shows a name you did not want, that document stays as it is.